**Approval records for async tools**

Approval records are the application's own account of which approvals and checks have passed. In a Claude API application that uses async tools, where results can arrive long after their calls, the code should refuse a risky tool call until those records show a pass. The records get their entries from the approver or the checking system itself. Nothing that Claude sends, and no text that a tool passes on, should ever fill them.